Reordering one tool in a request is enough to invalidate Claude's prompt cache with no warning. The same goes for a timestamp written into the system prompt or a revision to a message from an earlier turn. Finding the responsible change is easier once the Claude API points to the diverging area of two back-to-back requests, whether that is the tools, the message history, the system prompt or the model. Cache diagnostics is the feature that supplies this report.